**The system prompt as a place for late additions**

System prompt text, once cached, proved the worst place to add anything. On October 20, 2026, Anthropic sent Messages API requests to Claude Fable 5.1, Claude Opus 5.5, Claude Sonnet 5.5, and Claude Haiku 5.5, using the 5-minute prompt cache, automatic caching, and a breakpoint on a 20,000-token system prompt. Adding 25 tokens at its front or its end read nothing and rewrote the whole conversation, about 101,000 tokens. The API accepted those edits, but on the Claude API the same edit can get a 400 error on all four models when an earlier thinking block is sent back.